Ten retries in place of the default two is the choice that Anthropic's async tool loop tutorial makes for its Claude Messages API client. The reason is the background work: a test run may be in progress when the API is briefly overloaded, and the loop shouldn't end over that short overload. The setting that raises the count in the Python SDK is the client's `max_retries` argument, as in `anthropic.Anthropic(max_retries=10)`.